**Q: Our MCP server does more than expose tools. How much of that will carry over if we hook it up through Claude's Messages API?**

Only the tools will. Of the feature set in the Model Context Protocol (MCP) specification, Claude's MCP connector currently supports tool calls and nothing else. The connector is the beta feature that connects the Messages API directly to remote MCP servers without a separate MCP client.

When you plan the integration, count on the capabilities that your server offers as tools. You can enable all of them, allowlist some, denylist others or configure them individually. Anything your server provides through another part of the MCP specification is outside what the connector supports at present.